The marketplace listing for Microsoft Docs, a Claude plugin that connects to official Microsoft documentation, suggests four example prompts. They are "How does Cosmos DB partitioning work?", "Find the quickstart guide for Azure Functions in Python", "Show me code samples for the Azure Blob Storage SDK in C#", and "Verify that the method HttpClient.GetStringAsync exists in .NET 8".